An operations manager at an engineering firm runs a hybrid office, and every week she fields messages asking who sits where and which floor has room. Her company already tracks seating in a dedicated system, and she wants staff to handle these requests by asking an AI assistant in ordinary sentences.

If that system is Robin, a listing called "Robin (Workplace)" in the Claude marketplace addresses her goal. Robin is a workplace platform that teams use to manage desks, rooms and hybrid office schedules, and to optimize how their workplace is planned and used. The listing connects Claude to an organization's workplace, so users can book desks and plan how the office is used in plain language. The listing page, at claude.com/marketplace/plugins/robin-powered, has an "Add to Claude" link.